**INC-2101: fix and unfinished follow-up**

INC-2101, a mock incident record dated 2026-02-11 in Anthropic's "Ship Your First Managed Agent" workshop, resolved its fictional N+1 query regression (one database query per item instead of one per request) by reverting the offending commit, 5d0c7aa. Recovery took four minutes. The record also lists a follow-up that never shipped: a query-count regression test in CI (continuous integration) for the checkout and cart handlers. The owner given for that test is storefront, and the record marks it "Still open as of April."